**Q: What can I actually configure in Claude's voice mode?**

Voice mode, where you and Claude talk aloud, has four settings of its own:

- **Listening mode:** hands-free, where Claude listens throughout, or push-to-talk in the iOS and Android apps, where it hears you only while you hold the button.
- **Language:** many languages beyond English are available in beta. Claude doesn't detect yours automatically, so choose it before you start.
- **Voice:** pick the voice Claude speaks with from several options.
- **Model (paid plans only):** your usual chat model carries over as the default, and you can switch to a more capable one when the conversation calls for it.